While debugging a Model Context Protocol (MCP) client, Aisha notices that a server no longer announces an optional feature it used to list, yet still performs it. She starts writing a bug report, and her client refuses to use the feature.

The server may be behaving correctly if the extension was promoted to Core. Under SEP-3392 (Extension Lifecycle, created 2026-09-25), a promoted feature becomes part of the core protocol in a specific revision R, for example `2027-01-01`. Once R is released, any request that declares R or later gets the feature as core behavior, whether or not the extension identifier is advertised. A server responding under R or later does not need to advertise the extension or respond with it.

Aisha should check the protocol revision her request declares. If it is R or later, her client should treat the feature as core behavior.